A transcript from an agent on `claude-sonnet-5` or another Skills-supported model may show a long block of instructions midway through the conversation, inside the stdout of a Bash tool result. That block is a `SKILL.md` file the model chose to read. Above the conversation sit only the core system prompt and, appended to it, brief snippets for packages like bigquery, docx, nda-review, pdf, pptx and xlsx. This layout is how Agent Skills occupy the context window.